The only scope that terminal login requests by default on a self-hosted Claude Managed Agents server is `openid`. To request different scopes, set `login_scopes` in an entry of `auth.issuers`, the list of accepted OpenID Connect issuers. That field depends on a second one, the client ID of the application used for terminal login, which goes in `login_client_id`. A server with several issuers can have that client ID set on no more than one of them.